**Opening agent view just after clearing the prompt**

Suppose you delete everything in the Claude Code prompt, or step through your prompt history, and then want to jump to the list of background sessions. On versions before v2.1.337, that jump needed a second, confirming keypress. Claude Code v2.1.337 removed the confirmation for these two moments, which left a single press of the left arrow key, `←`, as enough to open agent view. Agent view is in research preview, and its keyboard shortcuts may change.